Two developers on a fitness-coaching app need to sign out of `ant`, the Claude API's command-line tool, for different reasons. One is pausing the project for a month and wants her setup to be quick to resume. The other is handing his laptop back and wants nothing left on it.

The CLI stores sign-ins under profiles, each remembering an organization and workspace. `ant auth logout` suits the first developer: it deletes the stored credentials of the active profile, the one used when a command names none, and leaves that profile's organization and workspace in place.

The second developer needs `--all`. It revokes the tokens on the server and clears every profile and credential, along with the organization and workspace settings.

```bash
# Active profile's credentials only
ant auth logout

# Every profile and credential
ant auth logout --all
```